**`--restricted` and cloud sessions in Claude Code**

The `--restricted` flag, available from Claude Code v2.1.248, starts a session in restricted mode, and such a session will not create cloud sessions. A cloud session would run outside the restricted process, so restricted mode would not be enforced there. Claude Code blocks the attempt on the client, before any contact with the server, which means no cloud session gets created. The terminal shows:

```text
Cloud sessions cannot be created from a --restricted session: they would not enforce it.
```